**`confirm:toggleExplanation` (Claude Code before v2.1.257)**

`confirm:toggleExplanation` was a keybinding action in Claude Code versions earlier than v2.1.257. Its default key was `Ctrl+E`. It worked on permission prompts for Bash and PowerShell commands, where it showed an explanation of the command that was generated by a model. The action name may turn up in a `~/.claude/keybindings.json` shortcut file written for those older versions.